To have Claude Desktop delete inactive Cowork (local mode) tasks after a chosen number of days, an organization with the HIPAA configuration applied (a Claude Enterprise organization setting) should look to Claude Code's managed settings, not the Claude Desktop policy. The retention key there is `cleanupPeriodDays`, and a Cowork-only organization still delivers it by that route. Unlike the other Claude Code keys that affect Cowork, it is read by the Claude Desktop app rather than by the running task, and it keeps applying when `requireCoworkFullVmSandbox` is `true`.